`POST /v1/memory_stores/{memory_store_id}/memories/{memory_id}` is UpdateMemory in Claude Managed Agents (beta). It targets an existing memory, a text document in a persistent memory store, by its `mem_...` ID. The request can change `content`, change `path` (which renames the memory), or change the two together. An optional `precondition` can also be sent.

```http
POST /v1/memory_stores/{memory_store_id}/memories/{memory_id}
anthropic-beta: agent-memory-2026-07-22

{"content": "...", "path": "..."}
```